Before a conference agenda builder switches to its cheaper mode, it has to know whether a question to the stronger model is still unanswered. The developer checks only whether the reply was marked as paused.

That check misses a case. In Claude's advisor tool (Messages API beta, header `advisor-tool-2026-03-01`), an executor model calls an advisor model by emitting a `server_tool_use` block named `advisor`. The call is pending when the response holds that block and no `advisor_tool_result` has a `tool_use_id` matching its `id`:

```json
{
  "type": "server_tool_use",
  "id": "srvtoolu_abc123",
  "name": "advisor",
  "input": {}
}
```

Two stop reasons can accompany this state. One is `stop_reason: "pause_turn"`. The other is `stop_reason: "tool_use"`, when the executor also called one of the application's own tools, such as a room lookup, in the same turn. Matching the blocks catches both. While a call is pending, the advisor tool has to stay in `tools`.